Claude Opus 5 appears in Anthropic's content moderation cost estimate at $5.00/MTok for input and $25.00/MTok for output, where MTok means one million tokens. Claude Opus 4.8 is listed at those same two rates. The third model in the estimate, Claude Haiku 5.5, is priced at $0.10/MTok for input tokens and $0.50/MTok for output tokens.